An exit code of 1 from the Anthropic Terraform provider's compatibility check has two possible causes: a breaking change was found, or there was a path the tool could not test. That result is separate from code 2, which signals that the tool itself could not run. A compatible change produces code 0. These codes are returned by tfcompat, the check behind the `breaking-changes` CI job in anthropics/terraform-provider-anthropic.